# How to carry a change into the Managed Agents merchant agent

These steps apply to the merchant agent in the anthropics/commerce-agents repository when it runs as an Anthropic-hosted agent on the Managed Agents API (beta). Its manifest, the file that describes the agent, is `merchant-agent/managed-agents/merchant-agent/agent.yaml`.

1. **Edit skills in the shared directory.** The manifest references `../../skills/`, so a skill changed there is picked up by the hosted agent the next time you deploy.

2. **Check the derived files after changing the prompt or tools.** `system.md`, the hosted system prompt, is derived from `merchant_agent.prompt`, and the custom tools in `agent.yaml` are derived from `merchant_agent.tools.registry`. Use `scripts/check.py` to compare those two, along with the tool lists in the managed-agents README, against their sources.

3. **Preview the deploy.** The deploy script is a dry run by default and prints the `/v1/agents` body:

```bash
scripts/deploy_managed_agent.sh merchant-agent/managed-agents/merchant-agent
```

4. **Deploy live.** With `--live`, the script uploads the five skills, creates the agent and prints its id:

```bash
export ANTHROPIC_API_KEY=<API_KEY>
export MERCHANT_MCP_URL=https://<YOUR_HOST>/mcp
scripts/deploy_managed_agent.sh merchant-agent/managed-agents/merchant-agent --live
```

5. **Read two documents before going to production.** `MERCHANT_MCP_URL` names the MCP server that you host in front of your back-office systems, and `merchant-mcp-server` is the reference version of it. For an account of what that server enforces, read `docs/safety.md`. For the change that a production deployment makes, read the identity section of the README that belongs to `merchant-mcp-server`.